Olu administers Slack for a university lab. He gave Claude ten repositories across the whole workspace, planning to trim the interns' channel down to one by attaching a shorter list there. The interns' channel still has all ten.

That is how grants work in Claude Tag, the Claude that works in Slack on Team and Enterprise plans. A repository grant for all of Slack or a workspace is a floor. An access bundle (a named set of connections, repository grants, domains, plugins, and instructions) bound to a workspace or channel adds repositories on top, and narrower scopes only ever add.

Olu should keep the wide grants small and add repositories channel by channel. The real ceiling sits upstream of any bundle, in the repository selection of the Claude GitHub App installation on github.com.